**How does Claude Code detect that a background session's terminal has died? A row flipped to failed on my WSL machine without me touching it.**

On Linux and WSL, Claude Code's background service does that monitoring itself. Each background session's terminal runs in a host process, and the service checks every one of those processes every few seconds. When a process has exited but its connection to the service never closed, the service marks the session failed.

The reason then appears on the session's row in agent view:

```text
terminal host process died — press Enter to restart
```

The conversation is saved, so pressing `Enter` on that row restarts the session and resumes it.